A Claude Desktop feature can remain off on one computer although server-managed settings allow it or leave its key unset. The cause is a value in that computer's highest-ranked MDM policy or managed settings file, and removing the value wherever it was set restores the feature. Administrators should avoid user-level `HKCU` registry values for this purpose. Four keys behave this way: `disableRemotePreviewScripts` (v5.1231.0 or later, Browser pane), and `disableBrowserExternalNavigation`, `disableMobileSimulatorTools` and `browserExternalPageTools` (v4.4212.0 or later).